Late on a Friday, a release manager pushes to a pull request that Claude reviewed the day before. She wants a fresh pass before she merges, but the earlier result stays in place, and she considers making a throwaway commit to force another look.

A comment is the direct route. In Code Review, the pull request review feature of Claude Code, a **Claude Code Review** check run titled **Code review skipped — no new changes** means that the result of an earlier review was kept after the latest push. To get a review anyway, she posts this at the start of a new top-level comment on the pull request:

```
@claude review
```

The command needs write, maintain, or admin permission on the repository. A check run titled **Code review queued...** or **Code review in progress...** shows that it worked.